**Q: Three of us have been writing Agent Skills for Claude, and we've ended up with `processing-pdfs`, `spreadsheet-analysis` and `process-pdfs`-style names side by side. Each looks fine alone. Does the mix matter?**

It does. Gerund names, noun phrases and action-oriented names are each acceptable for an Agent Skill, but inconsistent patterns within one collection should be avoided. Agree on a single style and apply it throughout, for example `processing-pdfs`, `analyzing-spreadsheets` and `managing-databases`.

A uniform pattern pays off in four ways. Skills are easier to refer to in documentation and conversation. People can tell what a Skill does from its name. Organizing and searching many Skills takes less effort. The library also stays professional and cohesive as you maintain it.